A failed request in a Claude API Message Batch can report nine kinds of error: invalid request (`BetaInvalidRequestErrorObject`), authentication (`BetaAuthenticationErrorObject`), billing (`BetaBillingErrorObject`), permission (`BetaPermissionErrorObject`), not found (`BetaNotFoundErrorObject`), rate limit (`BetaRateLimitErrorObject`), gateway timeout (`BetaGatewayTimeoutErrorObject`), API error (`BetaAPIErrorObject`) and overloaded (`BetaOverloadedErrorObject`). One of them appears as the inner `error` object when a result's `type` is `"errored"`. The type that covers all nine is `BetaErrorObject`.